**`capp_`: the Claude Tag Bundle ID**

`capp_` is the prefix on a Claude Tag Bundle's `id`, the value that replaces `{bundle_id}` in Claude Tag API paths. A valid ID of this kind yields `404` in two situations: no such Bundle exists, or the Bundle belongs to another organization. This `404` takes precedence, so a well-formed request receives it even when the request contains other errors. The Claude Tag API is a beta limited to Claude Enterprise organizations.